By the time your own pre-call code sees one of Claude's browser calls, the URL policy, the file policy, and `confirm` have already run on the original input. If that code then rewrites the input, say by altering the URL for `navigate`, the SDK doesn't recheck the new value. This describes the portion of an `execute` override ahead of the parent's `execute` call, in the beta browser toolset of the Anthropic Python and TypeScript SDKs.